**Case study: hill-climbing with only 25 eval cases**

Consider a team with a Claude-powered app and a pass/fail eval of 25 prompts. They want to hill-climb: run the eval, have an analyzer read failing transcripts, change the app, and repeat.

**No split.** The team treats 25 cases as a small set and does not divide it into train and test. All 25 are scored in every round. The analyzer gets a few targeted failure transcripts per round, not a fixed slice. The same approach would apply if the metric worked across cases, as ranking and pairwise ordering do, since such metrics fragment inside a slice.

**Reps carry the load.** Because model outputs differ from run to run, each prompt is repeated, and each repeat is called a rep. For a binary pass rate, the half-width of the 95% confidence interval is roughly `1/sqrt(n·reps)`. At 2 reps, 25 cases give about ±14 points. At 4 reps the product is 100, the same as 50 cases at 2 reps, which gives about ±10. The team sees these numbers, picks 4 reps, and logs each case in the form "3 of 4 reps passed" instead of a lone pass or fail.

**One catch.** Their runner generates an artifact once and then reuses it for all reps. Repetition tightens only the noise that it samples afresh, so the variance from that build is not reduced at all.

**The report.** With no held-out cases, every per-round score is marked directional. When a change raises the pass rate and the gain persists across reps, the team treats it as real signal and keeps iterating. They do not publish the headline figure.